**`experimental-ext-` repositories under SEP-3392**

The repositories `experimental-ext-interceptors`, `experimental-ext-variants`, `experimental-ext-triggers-events` and `experimental-ext-tool-annotations` hold Model Context Protocol (MCP) extensions. SEP-3392 (Extension Lifecycle, created 2026-09-25) classified all four as Experimental, the first maturity stage, and made no change to them. Some of these repositories host several Experimental extensions, `experimental-ext-tool-annotations` being one example. If one extension in such a repository requests Beta, it moves to an `ext-<area>` repository, and the remaining extensions stay where they are.